A platform lead at an insurance company declares a plugin marketplace for Claude Code in managed settings. Some developers had already added a marketplace of the same name from a different place, and she needs to know what happens to their plugins and data.

Claude Code 2.1.321 changed managed `extraKnownMarketplaces` in three ways. A declared name can't be added from another source. An entry from elsewhere is hidden. Plugins that the declared marketplace lists are reinstalled from it.

The release also covers take-overs from an undeclared source, which is her developers' case. Saved data is set aside for `cleanupPeriodDays`. Options and secrets are set aside until this command is run:

```bash
claude plugin restore-set-aside
```

She tells her developers that saved data is held for a limited period, while options and secrets wait for that command.